**Claude Tag through Terraform, and the alternative**

Managing Claude Tag with Terraform suits a team that keeps its other configuration in Terraform and wants to review a plan before Claude's settings change in Slack. The `anthropic_beta_claude_tag_*` resources in Anthropic's provider handle the API calls in that setup. A team that runs its own pipeline has a different recommended route, which is to sync settings from version control with the Claude Tag API. Both routes rely on that API, a beta offered to Claude Enterprise organizations only.